Where a developer submits their work depends on what they built. A plugin or a remote connector goes through the developer portal. A local Model Context Protocol (MCP) server packaged for Claude Desktop, known as a desktop extension, takes a separate path into the directory: the developer sends it through the desktop extension submission form.